**Grouping a session's requests by user prompt**

One prompt typed into Claude Code can lead to many API requests, including turns taken by subagents it launched. To let a gateway tie them together, Claude Code tags each of them with the same random UUID, and leaves the tag off requests that belong to no prompt. This needs v2.1.283 or newer, later than the v2.1.273 minimum for gateway hint headers generally, and custom base URLs must opt in with `CLAUDE_CODE_GATEWAY_HINT_HEADERS=1`. The UUID is sent as `x-claude-code-prompt-id`.